An MCP tunnel in Claude Enterprise is not limited to one connect token or one certificate authority (CA); it can hold several of each at once. That capacity sets the order for replacing a credential. Deploy the new token or CA first, and only afterward have an Owner or Primary Owner revoke the old one from the tunnel's page in claude.ai.